**SCIM base URL and SCIM secret token**

The **SCIM base URL** is the address to which an identity provider pushes user and group updates for Claude for Government. A tenant administrator pastes it into the provider's provisioning settings, where Microsoft Entra labels it *Tenant URL* and Okta labels it *SCIM connector base URL*. The **SCIM secret token** is the bearer token that authenticates the provider to that address. Clicking **Generate token** creates one, and its value, shown in full only once, goes into the provider's *Secret Token* or equivalent field.